**Using some other Vault login method with a self-hosted server**

Your HashiCorp Vault may rely on a login method that is neither `approle` nor `kubernetes`. A self-hosted Claude Managed Agents server can still keep vault credential secrets there. Vault Agent runs beside the server and writes its token to a file, for example `/run/vault/token`. The server's settings file then points at that path through `token_file`, the third login method of a `secret_store` section with `type: hashicorp_vault`.